**Q: Claude on Google Cloud comes in two flavors, one run by Anthropic and one by Google. A colleague told me only the Anthropic one can do structured outputs. True?**

Your colleague is mistaken. Structured outputs, which make Claude's response follow a JSON schema sent with the request, are stable on both variants: Claude Models on Google Cloud (Anthropic managed) and Claude Models on Google Cloud (Google managed). Whichever one your project uses, the feature has the same stable status. That status also holds on Anthropic's own Claude API and on Microsoft Foundry. If you're building something like a feedback classifier that returns a category and a sentiment as JSON, any of these four platforms supports it, provided the model you call is one that supports structured outputs.